**Quick status check on self-hosted workers for Claude Managed Agents: release stage, platforms, and data retention?**

The feature is in beta, with the beta header `managed-agents-2026-04-01`. It's offered on the Claude API and on Claude Platform on AWS, as a beta on both.

On retention, Managed Agents is not eligible for ZDR (zero data retention). There is one exception: self-hosted Managed Agents under Legacy ZDR. Outside that case, running the workers on your own hosts doesn't make the feature eligible. Sessions are stateful resources, and a session's transcript persists until you delete it, so a finished run doesn't remove its transcript.